**`safeguards_storage` in `org_workspace_policy_updated`**

In Anthropic's Compliance API, `safeguards_storage` is a field of the `org_workspace_policy_updated` activity listed by `GET /v1/compliance/activities`. It reports whether a Workspace that retains inference data must keep its safeguards data in External Storage after the Workspace Policy update, and which storage it may use. Its `type` values are:

- `optional`: External Storage is not needed for this purpose.
- `required_any`: External Storage is required, and any storage is allowed.
- `required_specific`: the Workspace must use listed External Storage, or storage bound to its user profile.

Only organizations enabled for this member receive it.